Chasing a lapse in a 3D-printer troubleshooting bot, a developer dumps every response header for a turn that went from Claude Fable 5.1 to Claude Opus 5. He finds a 200 and no diagnosis.

None is sent. The diagnosis header belongs to the prefix check, the test for edited histories, and this turn tripped the model check: Claude Opus 5 and Claude Fable 5 cannot read Claude Fable 5.1's thinking blocks (replayed reasoning). As of 2026-09-03, this downgrade was not a 400 in either `prefix_mismatch_behavior` mode, `"error"` or `"drop_block"`.

The evidence appears once the preserved-thinking beta header is on. Each omitted block is then listed:

```
{"type": "thinking_dropped", "reason": "model_binding_mismatch", "path": ...}
```

The reasoning is lost for that request only, and the dropped tokens are not billed.